`stop_sequences`, `output_config.format`, and a `tool_choice` of type `any` or `tool` are output controls that the Claude API rejects on an on-demand compaction request (beta `compact-2026-09-04`), the call that asks Claude to summarize a conversation. The SDK tool runner omits them from that request and sends them again on later ones. If one of them still causes a 400 on the compaction request, upgrade to the latest SDK version. A task budget is handled differently: the runner sends it unchanged, so leave `output_config.task_budget.remaining` unset, or the compaction request returns a 400 error.